The real MCP server for a library catalog assistant is weeks away, but its developer wants to test the tunnel now. For MCP tunnels on Claude Platform (research preview), a minimal Python server fills the gap. She saves it as `mcp-tunnel/hello_server.py`:

```python
from mcp.server import MCPServer

mcp = MCPServer("hello-server")


@mcp.tool()
def hello(name: str = "world") -> str:
    """Say hello to someone."""
    return f"Hello, {name}!"


if __name__ == "__main__":
    mcp.run(transport="streamable-http", host="0.0.0.0", port=9000, stateless_http=True)
```

The server exposes a single tool, `hello`, over streamable HTTP on port 9000. To run it beside the tunnel stack, she appends a service under `services:` in `docker-compose.yaml`:

```yaml
  hello-mcp:
    image: python:3.13-slim
    working_dir: /app
    volumes:
      - ./hello_server.py:/app/hello_server.py:ro
    command: sh -c "pip install --quiet mcp && python hello_server.py"
    restart: unless-stopped
```

The container installs the `mcp` package at startup and then launches the script. A proxy route of `echo: http://hello-mcp:9000` points the tunnel at it.